**Q: Is `input_tokens` my whole input? Also, Claude returned an empty string and `output_tokens` wasn't zero, which looks like a bug.**

On the first point, `input_tokens` is one of three parts. The total input tokens of a Messages API request are:

```
input_tokens + cache_creation_input_tokens + cache_read_input_tokens
```

The second point is expected behavior. Anthropic's API bills and rate-limits by token counts, and those counts reflect internal processing: the API transforms your request into a format suitable for the model, and the model's output goes through a parsing stage before it becomes the response. As a result, the numbers in `usage` don't match the visible request or response content one-to-one, and `output_tokens` is non-zero even for an empty string response.